The vendor-ai-review skill, part of the ai-governance-legal plugin in Anthropic's claude-for-legal repository, explains its purpose by contrast with the plugin's cold-start interview, the setup conversation that builds the team's practice profile. The interview captures what the team wants. vendor-ai-review checks what the team actually agreed to in a vendor's AI terms, and it flags the gaps between those two things.